**A Claude Code hook exits 0 but still produces a JSON error**

An exit code of 0 doesn't protect a Claude Code hook from an error notice about its stdout. Output assembled by concatenating strings can break when a value contains an unescaped quote or backslash, leaving something that resembles a JSON object but is invalid. Claude Code reports that as a JSON parse message, and the remedy is an encoder like `jq`, which escapes those characters. Output that is well-formed JSON yet doesn't fit the expected schema is reported differently, as a JSON validation message.